**Listing, measuring and updating archived files in Zoom**

Changing the auto-delete status of an archived file in Zoom takes a `PATCH /archive_files/{fileId}` request, whose operation ID is `updateArchivedFile`. Statistics about archived files come from `GET /archive_files/statistics` (`getArchivedFileStatistics`), and the list of archived files comes from `GET /archive_files` (`listArchivedFiles`). All three belong to the Archiving tag of the Zoom Meetings API, according to the Meetings reference in the partner-built Zoom plugin in Anthropic's anthropics/knowledge-work-plugins repository.